A freelance developer, Ines, finds that Claude Code works at home but fails with connection messages at a client's office. She starts rereading her prompts and project files, assuming she broke something.

These messages belong to Claude Code's network and connection errors, and most of them mean one of two things. A network request from Claude Code failed to reach its destination, or something between Claude Code and the API altered the response on its way back. A few also have a local cause, such as a failed archive write.

The usual origin is the local network, a proxy, or a firewall. For a cloud session, it is often the cloud environment's network policy. Ines should investigate the client's office network first, beginning with whether a proxy is required and whether the firewall allows the hosts Claude Code needs.